Sofia looks after developer laptops at a design agency. One contractor signs in to Claude Code with a personal Claude Max subscription, while the staff go through Amazon Bedrock. She wants to know whose machines send crash details.

Claude Code's error reporting is active only when four conditions hold together:

1. The user signs in with a Claude Pro, Max, or Ultra subscription.
2. Claude Code is v2.1.198 or later.
3. The connection goes directly to the Claude API.
4. The organization has neither a zero data retention agreement nor a HIPAA agreement.

Missing any one leaves it off. The Bedrock users don't connect directly to the Claude API, so they send no error reports by default. The contractor's reporting is on if the other three conditions are also met, and `DISABLE_ERROR_REPORTING=1` opts out.